**Claude for nonprofits on Claude Academy: an overview**

Claude Academy hosts a collection called "Claude for nonprofits." It gathers courses, guides and workflows for two audiences, nonprofit staff and admins, and its aim is to help a small team go further. Its subjects include grant research, donor outreach, impact reports, volunteer programs and setting up Claude for the organization.

Three resources sit under the heading "Start here."

The first is "Getting started with Claude for nonprofits." Claude has nonprofit pricing, and this guide explains how to access it. It also shows how to connect Claude to fundraising and donor management tools and how to get a team started.

The second, "Claude for nonprofits partnership guide for all users," is self-paced. Staff members use it to build confidence with Claude and to discover practical applications for their own role.

The third is "AI Fluency for nonprofits," which builds practical skills for collaborating with AI on nonprofit work. It is organized around the 4D Framework, whose four parts are Delegation, Description, Discernment and Diligence.

Beyond these starting points, the collection sorts its resources for working with Claude into five areas:

- Fundraising and development
- Programs and volunteers
- Measurement and evaluation
- Finance, strategy, and governance
- Communications and marketing

Connecting nonprofit tools is covered as well, under the heading "Connect your nonprofit tools."